# Code review: budget check for a long-running Claude agent

**Context.** This Python agent uses threshold compaction, the Messages API beta (`compact-2026-01-12`) that summarizes older context at a token threshold. The author wants a tool-heavy task to wind down near a total budget. The request already pairs a trigger with a pause:

```python
context_management={
    "edits": [
        {
            "type": "compact_20260112",
            "trigger": {"type": "input_tokens", "value": TRIGGER_THRESHOLD},
            "pause_after_compaction": True,
        }
    ]
}
```

The submitted handler for the `client.beta.messages.create` response:

```python
if response.stop_reason == "compaction":
    n_compactions += 1
    messages = [{"role": "assistant", "content": response.content}]
```

**Comment 1: the counter is never used.** A trigger, `pause_after_compaction` and a counter together yield an estimate of cumulative tokens, but the estimate has to be compared with the budget. With `TRIGGER_THRESHOLD = 100_000` and `TOTAL_TOKEN_BUDGET = 3_000_000`, check the product and ask for a conclusion when it is reached.

**Comment 2: overwriting `messages` is risky.** Dropping compacted messages is permitted, yet the API already ignores content blocks before a `compaction` block. Discarding them hurts when the block's `content` is `null`, because then nothing was compacted and the history is still required. It is also not always safe with async tools, since a call can still be running at the block.

**Suggested version:**

```python
if response.stop_reason == "compaction":
    n_compactions += 1
    messages.append({"role": "assistant", "content": response.content})

    if n_compactions * TRIGGER_THRESHOLD >= TOTAL_TOKEN_BUDGET:
        messages.append(
            {
                "role": "user",
                "content": "Please wrap up your current work and summarize the final state.",
            }
        )
```

**Comment 3: treat the figure as an estimate.** The product approximates consumption from the number of compactions. Its purpose is to decide when to add the wrap-up message so that the work concludes gracefully.